**Why one egress edit isn't enough on a live stack**

Pods of a running Claude Enterprise MCP tunnel on Helm keep their direct route to Anthropic after the first egress policy edit for a forward proxy. Removing that route takes a separate, later change, which waits until a check has shown every pod connecting through the proxy. This two-change sequence applies when the first edit placed the forward proxy, as a temporary entry, under `networkPolicy.egress.mcpServers` in the chart's egress policy.